Organizations that applied to host Claude Corps fellows and want to know the next steps have an on-demand walkthrough to consult. It lays out the timeline for the second cohort, describes the intake interview process in its revised form, explains selection and matching, and goes over the agreements and grants. Three organizations present it together: Anthropic, CodePath and Social Finance. The webinar's title is "Claude Corps Cohort 2: How to Become a Host Organization".